**Identifying the organization and the role**

A request for a role's permissions in the Claude API has to say which organization and which role it means, and the two identifiers take different forms. The organization is identified by a UUID, while the role is identified by a tagged ID that looks like `rbac_role_abc123`. In the List Compliance Role Permissions endpoint, `GET /v1/compliance/organizations/{org_uuid}/roles/{role_id}/permissions`, the UUID goes into the string path parameter `org_uuid`, and the tagged ID goes into the string path parameter `role_id`.